Amara, a mobile developer, installed Claude Code months ago and now wants to scan her app's code for vulnerabilities from the terminal. She also suspects she will want to adjust what the scan does for her project. Anthropic's instructions for the `/security-review` command in Claude Code are short. First she updates Claude Code to the latest version. Then, in her project directory, she runs the command:

```
/security-review
```

Claude searches the codebase for potential vulnerabilities and explains what it finds in detail. For her second wish, users can customize their own version of the command, and Anthropic's documentation describes how to do so. Amara can start with the standard command after updating and turn to the documentation when she wants a tailored version.